"Does this mean directory sync got turned on?" asks a support lead at a photo-printing kiosk company, pasting a record into the engineering channel. It is a Security posture activity from the Compliance API Activity Feed on Claude Platform, shortened here:

```json
{
  "created_at": "2026-10-20T15:04:00.220114Z",
  "control": "directory_sync_enabled",
  "action": "attested",
  "status": "accepted_risk"
}
```

It means the opposite. The `control` is one recommended setting or practice, and an attestation is a person's recorded statement about it. The action `attested` says an attestation was recorded for a control that had none. The status `accepted_risk` (Accepted risk) says the control is not in place and the organization accepts the risk. In this activity, `created_at` is when the person attested, and the full record's `actor` object identifies them by user ID and email address.